Billing (Can manage) is the permission that lets a custom role in Claude Enterprise set pooled group budgets, the shared monthly amounts that groups draw from. Owners, Primary Owners, and the Billing role can set pools as well. The Billing permission applies to the whole organization, so anyone who can edit one group's pool can edit every group's pool.